**Passing a setup token to an MCP tunnel on Docker Compose**

`init completed successfully` at the end of the log marks a finished setup run on a Docker Compose Claude Enterprise MCP tunnel. After the run, `data/` contains the proxy's server certificate and a certificate authority (CA); one that was already there is kept. If you hold a setup token for the correct tunnel, it reaches setup through the `API_TOKEN` variable, read at a prompt in the deployment directory. Research preview tunnels can use this from release 3.0.0.

```bash
( printf 'Setup token: '; read -rs API_TOKEN; echo; export API_TOKEN; docker compose run --rm -T -e API_TOKEN setup </dev/null )
```